**Q: If a company doesn't give any outlook, I assume an earnings update written with Anthropic's earnings-analysis skill can just skip the topic?**

It can't skip it silently. The skill's best-practices guide, in the earnings-reviewer plugin of the GitHub repository anthropics/financial-services, says that when there is no company guidance, the report should explicitly note that. When guidance is provided, changes to it should be analyzed and quantified. Either way, the update must supply updated forward estimates for both the current year and the next year. Old and new estimates have to be shown clearly, along with an explanation of what changed and why. Not updating estimates and ignoring guidance both appear on the guide's list of common mistakes.